# Four Data Partners of Claude for Financial Services, Compared

Anthropic's Claude for financial services page includes statements from several financial data providers. Each describes a different kind of data and gives its own account of how that data relates to Claude.

| Provider | Data it describes | What it says about the connection |
|---|---|---|
| Dun & Bradstreet | Commercial Graph and D-U-N-S Number | Brought into environments like Claude |
| Morningstar and PitchBook | Independent, analyst-backed intelligence | Brought to Claude for investors |
| FactSet | Market data, research and analytics | Claude runs in a hosted programmatic environment |
| Moody's | Ratings, research, public and private company information | Delivered through Model Context Protocol (MCP) servers and Smart APIs |

**Identity.** Dun & Bradstreet calls its Commercial Graph and D-U-N-S Number the global standard for business identity and relationships. With them, it says, AI systems and agents operate on verifiable data, understand real-world connections and deliver the deterministic, auditable outcomes that financial workflows require.

**Investment research.** The statement for Morningstar and PitchBook stresses decades of analyst-backed work, offered to support investors' decisions across public and private markets.

**Market data.** FactSet starts from client demand. Institutional investors, asset managers, hedge funds and banks increasingly want to run AI-assisted workflows directly against select sets of FactSet data, it says, and the Anthropic partnership lets them reason over that data.

**Ratings and company information.** Moody's describes its GenAI-ready data as enriched through a semantic layer, and says the partnership makes its data accessible directly where its customers are innovating.

Two of these providers also report internal use. Dun & Bradstreet team members use Claude in their own workflows, and FactSet credits firm-wide Claude Code adoption across its engineering organization with accelerating how quickly it ships these capabilities.